**Q: I've run accounts for years and tend to rank signals the same way across my whole book. Is that how Common Room's guide handles trials, customers and prospects?**

No. The fourth interpretation principle in the signals guide of the Common Room plugin's account-research skill is "Contextualize against account stage," and it names three stages with different priorities. For an account in a trial, conversion signals dominate. For a mature customer, the focus moves to expansion and churn-risk signals. For a prospect, intent signals are paramount; these are the guide's 3rd-party category, which includes hiring for relevant roles, funding announcements and tech stack changes. The stage of the account therefore decides which signals deserve the most attention.